Inside the Voila API plugin, a Claude marketplace plugin that serves as an integration guide for The Despatch Company's Voila API, the endpoint documentation is organized into nine categories. They are authentication, couriers, labeling, tracking, smart shipping, pricing and services, webhooks, utilities, and third-party integrations. The plugin's listing describes this endpoint documentation as detailed.